Neither of the two credential types for Anthropic's Admin API is universal in a Claude Console organization. API keys handle most endpoints but fail on the OAuth-only group, such as service accounts. The bearer token handles that group along with nearly every other Admin API endpoint, yet it is not accepted by the Activity Feed of the Compliance API. A job that both manages federation rules and reads the Activity Feed uses an `org:admin` OAuth token for the first task and an Admin API key for the second.